A client account hub is a Claude project dedicated to one client. Its knowledge base, the collection of documents Claude references in every chat of the project, keeps the client's brand guidelines, past deliverables and communication history together. Its project instructions, which guide Claude's behavior in all of those chats, are written so that Claude matches the client's tone and refers to the client's specific context when creating proposals or reports.